`choices[]` is the array that holds Claude's reply when an official OpenAI SDK calls the Claude API through Anthropic's OpenAI SDK compatibility layer. Its length is always 1, so Python code can read the answer at index 0. On the request side, the `n` field has a matching rule: it must be exactly 1, and any other value returns a 400 error.

```python
import os

from openai import OpenAI

client = OpenAI(
    api_key=os.environ.get("ANTHROPIC_API_KEY"),
    base_url="https://api.anthropic.com/v1/",
)

response = client.chat.completions.create(
    model="claude-opus-5-6",
    messages=[{"role": "user", "content": "Who are you?"}],
)

print(response.choices[0].message.content)
```